Getting a proposal, contract or other document ready for e-sign involves deciding the order in which signers sign and which signature fields the document needs. Automations.app's Proposal & eSign Proposals plugin for Claude includes a component that prepares the documents and plans both of these, and that also reviews signed PDF evidence and identifies eIDAS questions. That component is esign-proposals-and-documents.